**Q:** I've taught for twenty years and I'm finishing AI Fluency for pK–12 Educators on Claude Academy. Is knowing the 4Ds by name enough for the last quiz, or does it expect more than that?

**A:** Expect more than names. The final quiz in AI Fluency for pK–12 Educators covers what each of the 4Ds taught in the course looks like in everyday classroom and school scenarios. To prepare, take each of the four in turn and think about how it would show up in ordinary situations at a school. The 4Ds share the 8-question quiz with the meaning of AI Fluency, the places where generative AI falls short, and the protection of student data.